Noor, a technical writer, drafts a long follow-up instruction inside one of her unattended Claude Code tasks and sets it aside with `Ctrl+S` before lunch. When she returns, the draft is gone, so she now pastes such drafts into a scratch file.

`Ctrl+S` stashes a prompt inside an opened background session, the kind of conversation listed in agent view (`claude agents`, research preview). Before Claude Code v2.1.257, the stash lived only in the session's running process. It was lost when the session idled long enough for that process to stop, or when the session was stopped and then reopened. Version 2.1.257 began keeping the stashed prompt with the session itself. On that release or later, Noor stashes her draft with `Ctrl+S`, opens the session again later, and presses `Ctrl+S` to restore it, even if the process was stopped and started again in between.